**`/feedback` and `/bug` in Claude Code for Claude Science users**

`/feedback` and `/bug` are commands entered at the Claude Code prompt to submit feedback:

```
/feedback
```

```
/bug
```

For someone who has used Claude Science with a personal account on a Pro, Max, or Ultra plan, submitting through either command sends Anthropic both the report and the entire current conversation. Anthropic receives them for future improvements to its products and safety models.